**Q: Say the overnight export never shows up. Does morning-plant-pulse skip the report, or fall back on yesterday's numbers?**

It does neither. The morning-plant-pulse skill in the Claude for Manufacturing plugin tells Claude to run anyway, report the gap prominently, and never silently reuse yesterday's data. The record for that production day is stored as incomplete:

```
data_complete: false
```

The dashboard's trend then shows a gap for that day, never a zero. Partial data is handled in a similar way. If only one line's export is missing, the run reports on what is there and names what is missing.